**"Mechanical cognitive tax" across 5–15 matters**

When an in-house lawyer sends weekly status requests to outside firms on 5–15 matters, little changes between emails: each goes to the lead partner at the firm, each asks about status, pending decisions and budget, and each uses the department's house style for directing outside counsel. Anthropic's claude-for-legal repository calls this repetition "mechanical cognitive tax" and gives it as the reason for handing the drafting to a skill, with review and sending left to counsel. That skill is oc-status, part of the litigation-legal plugin.